# Worked Example: Tracing One Delegation Across Two Streams

Consider a Claude Managed Agents multiagent session (beta, `managed-agents-2026-04-01`) with a coordinator and one subagent named "researcher". Each runs in a thread, an isolated event stream. The coordinator's thread is the primary thread, and its stream is the session-level stream. A client watches both streams while one task is delegated and answered.

**The task goes out.** On the primary stream the client reads `agent.thread_message_sent`, with `to_agent_name` naming the researcher, `to_session_thread_id` giving its thread, and `content` holding the task. A later follow-up from the coordinator would use the same event. On the researcher's own stream, the identical task appears as `agent.thread_message_received`.

**The researcher works.** The session stream carries `session.thread_status_running`, meaning the thread started activity. Suppose a retryable error interrupts it: `session.thread_status_rescheduled` reports that the thread is rescheduling.

**The report comes back.** Now the labels swap. The researcher's stream shows `agent.thread_message_sent`, because that thread is the sender. The primary stream shows `agent.thread_message_received` with `from_session_thread_id`, `from_agent_name` and `content`. Had the researcher asked a question, the primary stream would have shown the same event type.

| Message | Primary stream | Researcher's stream |
|---|---|---|
| Task | `agent.thread_message_sent` | `agent.thread_message_received` |
| Report | `agent.thread_message_received` | `agent.thread_message_sent` |

Each event name describes the message from the position of the stream it rides on, which is why `_received` on the researcher's stream marks an incoming task here and says nothing about finished work. The report itself never streams as a live preview, since only plain assistant text does. If the researcher wrote nothing besides that report, a client that opted in to previews on its stream would receive no deltas.